**Channel-only access and environments**

Channel-only access is how Claude Tag can run in a Slack channel because a guest is present. In a channel where that is the case, sessions run on the standard environment. The usual environment choices have no effect there: not the channel's **Environment** setting, a matching channel rule, the workspace's setting, the **Slack** page's setting, or the organization's default environment.